`BetaManagedAgentsUserMessageEventParams` represents a user message as an event for a Claude Managed Agents session in the Java SDK (beta). Text is added with `addTextContent`, the event is placed in `EventSendParams` with `addEvent`, and the whole is posted to the session by its ID:

```java
client.beta().sessions().events().send(session.id(), EventSendParams.builder()
    .addEvent(BetaManagedAgentsUserMessageEventParams.builder()
        .addTextContent("Review the auth module")
        .build())
    .build());
```

The session's event stream should already be open when this call runs. That stream delivers only the events that occur after it opens.